The owner of an industrial company is ready to adopt AI and has a long list of possible starting points, from hiring to software to pilot projects. He wants one practical thing to do before the rest.

Anthropic put that question to David Humphreys, Chairman and CEO of TAMKO Building Products, asking which practical first step he would recommend. His answer was data, and he gave the reason in a sentence: "Because AI is only as useful as what it can see." At TAMKO, which makes asphalt roofing shingles, acting on that meant connecting Claude to the company's business systems, its plant sensor records and the libraries that hold its manuals and procedures. Humphreys repeated the point in his advice to other CEOs, telling them to "connect your data first."